A developer of a tabletop role-playing companion for iPad generates side characters with Apple's Foundation Models framework. She wants Claude to write the longer campaign arcs, and she has started sketching her own networking wrapper so that Claude looks like another model to the framework.

That wrapper already exists as Claude for Foundation Models, a Swift package. It makes Claude a server-side language model inside Apple's framework by conforming it to the `LanguageModel` protocol. She creates a `ClaudeLanguageModel` and hands it to a session:

```swift
import FoundationModels
import ClaudeForFoundationModels

let model = ClaudeLanguageModel(
  name: .sonnet5,
  auth: .apiKey(ProcessInfo.processInfo.environment["ANTHROPIC_API_KEY"] ?? "")
)
let session = LanguageModelSession(model: model)
```

The package is in beta and targets the server-side language model API that arrived in the OS 27 betas, so its APIs might change during the beta. The API key shown here is for development.